**Writing the network spec for a Claude browser sandbox. Does DNS need a rule too, or just web traffic?**

DNS gets its own rule. The egress policy for a container running a browser toolset driver's browser (beta, Python and TypeScript SDKs) has three parts:

1. **DNS:** allow it only to the container's resolver.
2. **Outbound connections:** allow only the hosts the task needs. If the rules match IP addresses, resolve the allowed hostnames when the container starts.
3. **Internal ranges:** block link-local and private address ranges in both IPv4 and IPv6, which includes the cloud metadata address `169.254.169.254`.

Note in your spec where the rules are enforced. Those applied outside the container, such as a Kubernetes NetworkPolicy or a cloud firewall, don't see loopback traffic inside it.